**`anthropic.Transport` and `anthropic.ProxiesTypes`**

`anthropic.Transport` and `anthropic.ProxiesTypes` were top-level exports of the Anthropic Python SDK in its `0.x` releases, serving as unused aliases of `httpx` types. Version 1 removed both, together with `anthropic._types.AsyncTransport` and `ProxiesDict`. The SDK's HTTP layer in v1 is `httpx2`, an API-compatible fork of `httpx` maintained by the Pydantic team, and the replacements come from it:

| Removed | Use instead |
| --- | --- |
| `anthropic.Transport` | `httpx2.BaseTransport` |
| `anthropic.ProxiesTypes` | `httpx2.Proxy` or a proxy URL string |
| `anthropic._types.AsyncTransport` | `httpx2.AsyncBaseTransport` |